A developer runs a remote ticketing server that asks people to sign in partway through a tool call. Support staff report that calls time out while they are still typing their credentials. The developer made the server send regular progress messages as a workaround, and nothing improved.

Both observations match how Claude Desktop on 3P treats `toolTimeoutSec`, the field on a `managedMcpServers` entry that caps how many seconds Claude waits for one tool call to that MCP server. Progress messages do not extend the limit. Time that a user spends on a sign-in or consent step during the call counts toward it. A server that asks for sign-in therefore needs a generous value, covering both the person's time and the work itself. The administrator sets a whole number from 5 to 3600; other values are ignored.

```json
"toolTimeoutSec": 600
```